A declared file-reading tool gives a harness two ways to hand Claude an untrusted file. The harness can tell Claude to read the file with the tool, leaving the file's text out of that instruction. Or it can append the call itself after the next user message:

```
user:      next user message
assistant: tool_use     id = A  (file-reading tool)
user:      tool_result  tool_use_id = A  (file text)
```

The `user` message with the result follows the `assistant` message directly. Both messages remain in the history, and every new version of the file is appended as another pair with a new `id`.